The ClickFunnels connector for Claude has one stated requirement for connecting: a ClickFunnels account with team admin access. The connector, found in the Claude marketplace, links Claude to the account so that a user can view, create and update funnels, contacts, courses and store data by asking Claude in conversation.